**Two sessions from one deployment, two different caps**

One session shows a cap of `"2000"` cents ($20) and a newer one shows `"500"` cents ($5), although both came from the same Claude Managed Agents (beta) deployment. This is the expected result when the cap was edited between the two starts. The older session was already running and was not touched, while the later one picked up the new figure, because changing a deployment's `budget` affects only sessions started after the change.